# Worked Example: Reading a $100K Cap

Suppose a hypothetical SaaS vendor's agreement caps direct damages at $100K, leaves consequential damages uncapped, and gives uncapped indemnities for data breach, IP and confidentiality. The vendor-agreement-review skill, from the commercial-legal plugin in Anthropic's claude-for-legal GitHub repository, directs Claude through the clause as follows.

**Which damages are capped?** The finding must say whether the cap applies to all liability or to direct damages alone, and give both treatments. Here direct damages are capped and consequential damages are not. The skill makes the same point with a 12-month cap: one limited to direct damages, with consequential damages uncapped, differs completely from an aggregate one.

**What escapes the cap?** Carveouts are the liabilities above the cap. The skill describes a $100K cap with these three uncapped indemnities as functionally uncapped for the claims that actually arise in SaaS disputes. After listing what is above and below the line, Claude uses wording like the skill's model: "The cap covers [general contract breach]. Data breach, IP indemnity, and confidentiality are carved out and uncapped. For this vendor's risk profile, the capped surface is [meaningful / nominal]."

**What does the playbook want?** The team's practice profile should hold positions for direct cap, indirect damages, carveout list and cap base. If this team had only one "standard position" field, Claude would note: "Your playbook has a single cap position — consider splitting into direct/indirect/carveouts/base for more precise review."

**Does governing law matter?** If the clause also excluded liability, the skill's jurisdiction notes would come into play. They say that some US states limit exclusion of gross negligence or willful misconduct, and that EU and UK unfair contract terms rules, citing UCTA 1977 and the Consumer Rights Act 2015, constrain consumer exclusions. The item carries the tag `[jurisdiction — verify]`.